**Stopping a plugin from reaching a service through its own server**

When a Claude Code plugin bundles an MCP server for a service whose connector is already blocked, the plugin still isn't blocked, because the connector block does not extend to it. To shut that route, an administrator has to control which MCP servers load. The tool for this is the MCP server restriction in managed settings, and it must be in the managed settings installed on every computer.